The `[elapsed 252s]`-style stamp, which reports elapsed seconds to a Claude API agent, has a position that depends on the request. On the opening request it is a text block of its own, following the task. When the newest `user` message holds tool results, it is instead joined to the text of the final tool result, with one blank line before it:

```
...end of the last tool result's text

[elapsed 252s]
```